**Which error means "out of credit"? I want a single constant for it.**

One constant won't cover it. In Claude Platform OAuth linked billing (beta), where your app bills requests to a customer's Claude organization, the code depends on timing and setup:

| Customer's state | Error |
| --- | --- |
| Billing set up, no credit when the request arrives | 402 `linked_organization_spend_limit_reached` |
| Credit runs out after Claude starts replying | Usually `linked_organization_billing_unavailable` |
| No billing set up at all | 403 `user_profile_not_billable` |

None of these codes proves that credit is the cause. A suspension can also cut a reply and produce `linked_organization_billing_unavailable`. A spend cap or monthly spend limit can trigger `linked_organization_spend_limit_reached`, and the `403` has other causes too.